**Q: I was reading a Claude Help Center article and it didn't solve my problem. Do I have to go back to the app and dig through the menus to contact support?**

No, you can start from the page you're on. If you are logged in to your Claude or Console account, click the icon in the lower right corner of any Claude Help Center page. That opens the support messenger, where you can start chatting with Fin, Anthropic's AI support bot.

This route works for any account type, whether you use Claude or the Console. The condition is that you are logged in to your account. If you can't log in, the message icon in the same corner lets you start a conversation and select "I can't login."